**I'd always assumed `/batch` in Claude Code was git-only. Our project lives in SVN. Are we out of luck?**

You can use it, provided two things are in place. First, you need Claude Code v2.1.281 or later, the version required for running `/batch` outside a git repository. Second, configure a `WorktreeCreate` hook, which replaces Claude Code's git worktree logic with your own way of creating an isolated working directory. Each `/batch` subagent then publishes its change using your project's version-control commands, SVN's in your case. When a subagent can't open a pull request, it tells you what it published instead.